**I'm new to data catalogs. If I connect DataHub to Claude, can the agent see how people actually query a table, or only its description?**

It can see real usage. DataHub's MCP server, available as a plugin in the Claude marketplace, surfaces real SQL queries to show how data is actually used. Two of its tools relate to SQL: get_dataset_queries and draft_sql_for_tables. This query information comes alongside the other context the server provides, such as documentation, ownership and quality signals, so an AI agent has both the written description of a dataset and examples of how it is queried.